`.with_raw_response` is a property on resources and on the client in the Anthropic Python SDK. A method called through it returns the raw HTTP response, which exposes headers and other metadata. The usual result stays available: `.parse()` gives the object that `messages.create()` would have returned.

```python
from anthropic import Anthropic

client = Anthropic()

response = client.messages.with_raw_response.create(
    max_tokens=1024,
    messages=[{"role": "user", "content": "Hello, Claude"}],
    model="claude-opus-5-6",
)

print(response.headers.get("request-id"))
message = response.parse()
print(message.content)
```